When a vehicle-history report reveals a past accident, a used-car pricing assistant ought to reconsider its estimate before it pulls comparable sales. The developer needs reasoning that can happen after data comes back, and not only at the start.

Adaptive thinking on the Claude API fits. After a tool result it appears when the result calls for it, on every model that has adaptive thinking. The other thinking types behave differently at that point in the loop. Extended thinking, which is deprecated, appears after a tool result only with a beta. The `"between_tools"` type produces no reasoning, though progress updates come back with text. With `"disabled"`, no thinking occurs.

Adaptive thinking doesn't promise a block after each result, so the assistant's code must also accept a response that has no `thinking` block.